**Q: Claude Code Migration Kit, run1-toml parity scripts. How do I make them use my own clone?**

Set two values. The parity harness in `examples/run1-toml` of anthropics/code-migration-kit-with-claude-code is made of two files, `py_side.py` and `node_side.mjs`. To point that harness at a local clone, set:

- `TOML_SRC` to the Python source checkout
- `TOML_TS_DIST` to the built TypeScript dist

These files come from the kit's first dogfood run, which migrated the PyPI package toml 0.10.2. The package was analyzed and never vendored into the kit. Keep in mind that everything in `run1-toml`, the harness included, is preserved as run artifacts and is not offered as a runnable demo.